**Letter to a new teammate: where our Claude moderation code begins (Python)**

Welcome aboard. Read the prompt before anything else. Claude has to interpret our application's moderation requirements correctly, so building starts with a prompt that defines those needs. Ours follows Anthropic's `moderate_message` example, which asks whether a message warrants moderation under the unsafe categories that we chose:

```python
unsafe_category_str = "\n".join(unsafe_categories)

assessment_prompt = f"""
Determine whether the following message warrants moderation,
based on the unsafe categories outlined below.

Message:
<message>{message}</message>

Unsafe Categories:
<categories>
{unsafe_category_str}
</categories>

Respond with ONLY a JSON object, using the format below:
{{
"violation": <Boolean field denoting whether the message should be moderated>,
"categories": [Comma-separated list of violated categories],
"explanation": [Optional. Only include if there is a violation.]
}}
Do not include markdown formatting or code fences in your response."""
```

Notice the layout. The prompt is an f-string, the user's text sits in `<message>` tags, and the categories go one per line between `<categories>` tags. The response template is wrapped in `{{` and `}}` so that literal braces reach Claude.

Please leave the "ONLY a JSON object" line and the final sentence in place when you edit. The function hands Claude's reply text straight to `json.loads`, with no cleanup step between them.

To see results, run the sample comments through the function, which returns three values:

```python
for comment in user_comments:
    print(f"\nComment: {comment}")
    violation, violated_categories, explanation = moderate_message(
        comment, unsafe_categories
    )
    if violation:
        print(f"Violated Categories: {', '.join(violated_categories)}")
        print(f"Explanation: {explanation}")
    else:
        print("No issues detected.")
```

A flagged comment shows its categories and the explanation. A clean one shows "No issues detected."